**What are the actual steps if I want Claude to answer questions from my own documents?**

The pattern you want is retrieval-augmented generation (RAG), which finds the relevant parts of your documents and hands them to Claude along with the question. The complete pipeline has seven steps:

1. Chunk your source documents.
2. Generate an embedding (a list of numbers representing the text) for each chunk.
3. Store the embeddings in a vector database.
4. When a user asks a question, embed their query.
5. Find the most similar stored embeddings using cosine similarity.
6. Add the relevant chunks to a prompt together with the user's question.
7. Send the enhanced prompt to Claude for a response.

Claude appears only in the last step. The six steps before it prepare the documents and select the context that Claude receives.